The content-creation skill of Anthropic's marketing plugin provides seven headline formulas, with brackets marking the parts a writer fills in:

- "How to [achieve result] [without common obstacle]"
- "[Number] [adjective] ways to [achieve result]"
- "Why [common belief] is wrong (and what to do instead)"
- "The [adjective] guide to [topic]"
- "[Do this], not [that]"
- "What [impressive result] taught us about [topic]"
- "[topic]: what [audience] needs to know in [year]"

Every formula comes with a sample headline, such as "7 Proven Ways to Reduce Customer Churn" for the second.